An existing patent search report can be put through a quality check with the Patsnap IP Plugin, made by Patsnap for the Claude marketplace. The same applies to novelty and inventive-step reports, freedom-to-operate (FTO) reports, EoU reports and invalidity search reports. The review looks at items such as search terms and queries, which references were selected, and the original evidence. The skill responsible is patent-search-report-reviewer.